One feature of self-hosted Claude Managed Agents is disabled in two sets of configuration files during a rollback, the new release's and the old release's, so that it remains off no matter which of them gets started. The reason is file loss: on 0.17.x or earlier, and following any restore of a backup, it can delete files that someone still needs. Operators disable it even when they intend only to redeploy, because a restore may turn out to be necessary. The feature is idle cleanup, which removes a session's `/workspace` files after a set idle time.